**Credentials needed to read and edit Claude Tag Bundle repos via API?**

Beyond the general Claude Tag API prerequisites, you need an Enterprise Admin API key, placed in the `ANTHROPIC_API_KEY` environment variable. The API is in beta and serves Claude Enterprise organizations only. Two scopes matter:

* `read:claude_tag` lets the key read the Bundle's repository lists.
* `write:claude_tag` lets the key change them.

You also need the ID of the Bundle, the thing attached in Slack that grants Claude its GitHub access. Bundle IDs begin with `capp_`, as in `capp_011CZkZjLP1cWxj5EtMmdgbq`. A job that reads the current lists and then updates them uses both scopes.